Elena edits a museum newsletter and asks Claude to write short exhibit blurbs. One comes back as a bulleted list, the next as three formal paragraphs, and a third takes "brief" to mean six words. She keeps adding adjectives to her instructions without much change.

Including examples in the prompt addresses all three symptoms. The evaluation set of the Claude Cookbook's Retrieval Augmented Generation guide, published July 2, 2024, in the period of the Claude 3 models, lists what examples do. They reduce misinterpretation of instructions, they enforce consistent structure and style, and they guide Claude toward the desired output.

Elena can paste past blurbs she liked below her instructions, label them as examples of the result she wants, and then supply the details of the new exhibit. The samples show the length, layout and tone that her adjectives only described.